**Q: I'm new to this. My handler for Claude file downloads covers the "not downloadable", "expired" and cmek errors. Have I missed any of the endpoint's own codes?**

Two are missing: `claude_code_key_creator_not_member` and `organization_on_hold`. The Download File endpoint (`GET /v1/files/{file_id}/content`) in the Claude API's beta Files API can return both, each with HTTP status 400. You read them, like the endpoint's other codes, from `error.details.error_code` in the response body.

Adding them brings you to the full set of six, alongside `file_not_downloadable`, `cmek_key_disabled` and `cmek_key_network_blocked` (all 400) and `file_expired` (404). The general HTTP errors of the Claude API can still occur in addition to these.